An engineering manager at a logistics firm is asked by his team to approve a Python add-on for Claude. Before saying yes, he wants to know who built it and whether anyone has checked that the builder is who they claim to be.

The add-on is MSApps Python LSP, and its Claude marketplace listing answers both questions. The maker is MSApps, and the developer tier shown is Verified. According to the listing, "Verified plugins come from developers whose identity Anthropic has verified." What the tier tells him, then, concerns the identity of the developer. For his team's records he also notes where the marketplace files the plugin, which supplies Python code intelligence through the Pyright language server: it sits under two categories, Engineering and Code.